**I'm new to configuring Claude Code. I added my organization's UUID to my settings, and now the keyless Console sign-in isn't offered anymore. Did I break something?**

Nothing is broken. This is a side effect of `forceLoginOrgUUID`, the setting that holds your Anthropic organization's UUID. As soon as a settings file contains that key, Claude Code no longer offers the keyless Console sign-in in the sessions that the file covers.

The kind of file makes no difference here. User settings (`~/.claude/settings.json`), project settings (`.claude/settings.json`), local settings (`.claude/settings.local.json`) and managed settings all trigger it, even though only a managed source makes Claude Code check which organization a login belongs to.